# Design note: running both Claude browsers in one organization

**Context.** An organization on a Claude Team or Enterprise plan can offer the built-in browser, which lives in the side panel of Claude Desktop, the Claude in Chrome extension, or both. This note describes how the two behave together.

**The organization switch for the extension.** Admins turn Claude in Chrome on or off from `https://claude.ai/admin-settings/browser-extension`. Internal instructions should allow for two layouts, because the link leads either to **Browser access** in **Organization settings > Capabilities** or to **Organization settings > Claude in Chrome**.

**One site policy.** The allowlist and blocklist are shared. They apply to the extension and to the built-in browser, including the browser in Claude Code, so a single set of entries covers every one of them. For organizations handling sensitive data, Anthropic's recommended practice is a restrictive allowlist.

**Order of use belongs to the user.** With both browsers on, each person chooses which one Claude opens first. Existing Claude in Chrome users stay on the extension by default, while all other users start with the built-in browser. Support staff should expect a mix of defaults across the organization.

**Fallback.** A preference doesn't pin a task to one browser. When the preferred browser is unavailable, Claude continues in the other. A user who needs a particular browser can ask for it by name, and Claude will then ask before switching. The shared site lists still apply after a switch in either direction.